**My retry wrapper normally rides out errors, but one 400 from Claude Fable 5.2 fails all five attempts. It started after we fixed a typo in an earlier user message. Longer backoff?**

Backoff won't help, because the request body itself is the problem. Claude Fable 5.2 runs a prefix check on Messages API requests: each `thinking` block is valid only against the `system` prompt, `tools` and messages that preceded it. Your typo fix changed one of those messages, so sending back the thinking blocks that followed it fails the check and returns a 400 error. The identical body fails identically however often you resend it. An edit to `system` or `tools` has the same effect. Leave earlier turns as they were and only append new ones.